**Q: What changed in version 0.5.0 of the Anthropic Terraform provider?**

A: Version 0.5.0, released on 2026-12-21, has one changelog entry: it removed the endpoint that deletes Admin API keys. The entry appears under Features with the `api` scope.

The provider manages an Anthropic organization and Claude Managed Agents resources as code. `terraform init` installs it from the Terraform Registry for any configuration that uses `source = "anthropics/anthropic"`, its only official address. It is in public beta, and its README warns that breaking changes may require updates to your configuration as development continues.